**Why the MCP Filesystems Working Group starts with an existing proposal**

Creating and deleting resources are operations that the Model Context Protocol (MCP) Filesystems Working Group intends to define, and an existing proposal already addresses both through `resources/create` and `resources/delete`. For that reason the group begins by engaging the proposal's author. The proposal that comes first on its agenda is Resource Submission for Agent Coordination, numbered SEP-2571.